Sometimes a practitioner using the claude-for-legal regulatory-legal plugin wants to work with no client matter active, relying on practice-level context alone. The plugin records that state in the practice-level CLAUDE.md, where the `Active matter:` line takes this value:

```
none — practice-level context only
```

Claude sets the value and confirms with the user when the matter-workspace skill is run with its `none` subcommand, `/regulatory-legal:matter-workspace none`.